**Admin API credential for a customer's EFS bucket**

The Admin API calls that connect a customer's bucket for Enterprise Frontier Safeguards (EFS) on Claude Platform are the calls used for customer-owned storage, sent with settings specific to the customer's bucket. One of them is the registration call:

```
POST /v1/organizations/external_storage
```

Authenticate with the credential for customer-owned storage requests, following the authentication steps for Amazon S3 or for Cloud Storage as appropriate. The credential used for customer onboarding calls is the wrong one here.